**What keeps billing after the operator service account changes?**

*My understanding is that customer access tokens belong to the customer, so picking a new operator for our Linked billing app shouldn't affect them.*

It does affect them. In Claude Platform's Linked billing beta, the operator service account is the only account that can bill your linked customers, and a customer's own access token counts as that account. Shortly after you change the operator, requests with a customer access token that you already hold stop billing customers. So do requests made as the earlier service account.

Requests as the new operator service account can still bill your linked customers. The exception is when you've turned off operator-only authentication: in that case only customers' own access tokens can bill.